Lena works in investor relations and is checking a draft briefing that reads like an essay: long sentences, few figures, and no sign of what the reader has to decide. She wants a short checklist of what a good draft should contain.

The style guidelines of the executive-briefing skill, part of the research agent in Anthropic's claude-agent-sdk-demos repository, list five things Claude should do when writing a briefing for executives:

- Use numbers and metrics where possible.
- Keep sentences short and direct.
- Use bullet points liberally.
- Highlight decisions that need to be made.
- Include clear next steps with owners.

The skill's stated premise is that executives are busy. Checked against the list, Lena's draft needs figures wherever they can be had, shorter sentences, bullets in place of paragraphs, a visible decision, and a named owner for each next step.